**Is the TypeScript worker just better at noticing a hung MCP server? In our tests it errors out way before Python does.**

The gap comes from which backstop fires. On a Claude Managed Agents self-hosted worker (beta), a call to a wrapped MCP server that hangs with no client timeout waits for a fallback mechanism, and the SDKs use different ones. In TypeScript, the MCP SDK's default request timeout ends the call after about a minute. In Python, and in Go as well, the worker's tool call limit does the job after 325 seconds. Either way the outcome is an error tool result. Those two waits describe clients that have no timeout, so setting a timeout on the MCP client in each worker removes your dependence on the backstops.